**Q: Now that Claude Cowork runs on web and mobile, does the desktop app still offer anything extra?**

It does. Anthropic's July 7, 2026 announcement described the Claude desktop app as the full Claude Cowork experience and as the place for deep work. On desktop, Claude can also use your local files and your browser. What the web and mobile versions add is reach: people who couldn't install a desktop app can use Cowork too. For a breakdown of what is available on each of the three surfaces, Anthropic points users to its Help Center.